`tools_changed` covers two families of causes in Claude API cache diagnostics, the feature that locates where consecutive requests diverge. In the first, tools were added, removed or reordered between turns. In the second, the JSON of a tool's `input_schema` was serialized non-deterministically. Either way the `tools` array no longer matches the previous request. Send the same tool list on every turn, keep its order fixed, and serialize schemas deterministically, for instance with sorted keys.